# Worked example: estimating SSH uploads for an offline Claude Desktop on 3P rollout

An administrator deploys Claude Desktop on third-party (3P) with the offline installer and sets `disableAutoUpdates` to `true`. Six developers will use SSH remote sessions. Each has a separate user account on each of two Linux hosts. How much data goes to the hosts?

**What is uploaded.** Claude Desktop puts two programs on a host: the remote server and the Claude Code engine. A package from the offline installer includes copies of both for Linux hosts, and the app sends them over the SSH connection. The remote server is about 3 MB and the engine is about 100 MB, so one upload of the pair comes to roughly 103 MB.

**How often it is uploaded.** Expect one upload per user account on a host, per Claude Desktop version. Accounts on the same host are counted separately.

**First rollout.** Six accounts on two hosts make 12 account-and-host pairs:

```
12 × (3 MB + 100 MB) ≈ 1,236 MB
```

**Next release.** The version of Claude Desktop decides which version of the remote server and the engine a host gets. Because `disableAutoUpdates` is set, the programs on the hosts stay as they are until the administrator distributes a new installer. Once all six developers run the new version and connect to both hosts, the same 12 uploads happen again, for about another 1,236 MB.

The estimate holds for Linux hosts only, since the offline installer has no copies of the programs for macOS or Windows hosts.